**Where in `registry.yaml` does a new Claude Cookbooks entry go?**

The `add-registry` command in anthropics/claude-cookbooks tells Claude to maintain alphabetical ordering by path within `registry.yaml`. The sort key is the `path` field, which is the notebook's location relative to the repository root (the template uses `category/notebook_name.ipynb`), and not the title or the date. The instruction includes a fallback: if the ordering is unclear, Claude appends the new entry to the end of the file. Either way, the edit comes after the user has reviewed and approved the proposed entry.